A platform administrator hears from her team that resumed conversations in the Claude Code VS Code extension lose plan mode, a permission mode that Claude Code v2.1.246 or later normally restores when a conversation ended in it.

Their setup may explain it. In four cases, Claude Code restores plan mode only if the person switched to plan mode in VS Code extension version 2.1.335 or later:

- The extension chooses the starting permission mode from `claudeCode.initialPermissionMode` or from the mode selected in an earlier conversation.
- The `claudeCode.claudeProcessWrapper` setting is configured.
- A deny rule removes the `ExitPlanMode` tool.
- The `permissions.denyInsteadOfPrompting` setting is on.

If any case applies and the switch happened on an older extension version, developers who want to keep planning set the permission mode to **Plan** before sending their next message.